**Alerts that stopped earlier than requested**

Olu asked an MCP server to keep sending his sales team's email alerts for a week, set a renewal timer for day six, and found that deliveries had stopped on day one.

In the MCP Events extension (SEP-3415, created 2026-10-05, status Final), `ttlMs` in `events/subscribe` is only the client's optional suggested lifetime. The authoritative grant is `refreshBefore`, always present in the response: an ISO 8601 expiry timestamp such as `"2026-02-19T16:30:00Z"`, or `null` for no expiry. It SHOULD be no later than the suggestion, though a server MAY raise an impractically short suggestion to its minimum TTL. `null` is granted only if the client sent `ttlMs: null`.

Unless granted no expiry, Olu's client MUST call `events/subscribe` again with the same subscription key before `refreshBefore`. The server grants a TTL again on each refresh, so he reschedules from every response.